**I was browsing the anthropics/oncall-kit repo on GitHub and found incident threads like INC-2018.md. Those are made-up examples, right, and not real outages?**

Yes, they are invented. The On-Call Kit repository keeps fictional incident threads as test fixtures under `test-fixtures/corpus/threads/`, and `INC-2018.md` carries the label "FICTIONAL — test fixture" in its heading. The file imitates a conversation in an incident channel, dated 2026-06-09. An alerts-bot message reports `mq-depth` firing at 08:38, and a responder named Priya Shah checks the `mq.depth` panel, searches the coordinator logs and looks for a deploy touching the coordinator. She gives the root cause as "slow drain overnight; capacity dip," records the fix as "noted; auto-recovered," and resolves the thread once metrics return to baseline.